**Internal identity provider, plain HTTP, never leaves our network. Surely self-hosted Claude Managed Agents makes an exception for that? We're upgrading from 0.16.0.**

The exemption covers the quickstart's mock sign-in provider, not your own provider. When you upgrade from 0.17.0 or earlier, which includes 0.16.0, and an `issuer_url` in your settings begins with `http://`, the new release won't start until that identity provider uses HTTPS.

Move the provider to HTTPS first, while the old release is still running. Keep the same provider, the same issuer entry `name`, and the same caller subjects during the move, because the server uses the entry `name` and the subject to record who owns each resource.